**Quiet days vanish from my chart since leaving the legacy Usage and Cost API. Should I just zero-fill every gap?**

Fill most gaps, but not recent days, whose data might not have arrived yet. The Usage and Cost Analytics API (beta) returns no row where there's no usage, so you rebuild the daily report yourself. Request `time_bucket_width=1d` with the same `group_by[]` as before and page with `limit=1000`. In Python:

```python
import anthropic

client = anthropic.Anthropic()

rows = client.beta.organization.analytics.usage.list(
    starting_at="2026-09-01T00:00:00Z",
    ending_at="2026-09-08T00:00:00Z",
    time_bucket_width="1d",
    group_by=["model"],
    limit=1000,
)

for row in rows:
    print(f"{row.starting_at} {row.group.model}: {row.usage.total_tokens}")
```

Group the rows by `starting_at`, then insert zeros for the older missing days. This example doesn't sort by date; add `order_by=time&order=asc` to the request to get the days in order.